**A Jupyter cell stays on `[*]` during PDF creation with Claude Skills**

When a notebook cell shows `[*]` for a minute or more after a PDF request, the request is likely still running, and patience is the advice. A wait of 1-2 minutes is typical for simple documents, according to the Claude Cookbook's Skills introduction (October 2025, Python SDK, default model `claude-sonnet-4-6`). This timing applies to beta Claude API requests that load Anthropic's `pdf` skill.